One integration for Google Drive, a second for Slack, a third for Figma: according to Anthropic, this was how tools used to be linked to large language models, with custom code written for every application and database. Replacing those separate pieces of code with one standardized format, usable by Claude and by other AI applications, is the job of the Model Context Protocol (MCP).